Directing an agent's finished work to a location that its sandbox already holds takes one flag in the Create Session (Amazon Bedrock) request for Claude Managed Agents, a beta endpoint at `POST /anthropic/v1/sessions`. Leaving the flag out or sending null both mean false, so the path is not marked as a place for finished work. Setting it to true has the model told to place completed work at the path. The flag is `is_output` on the `sandbox_path` resource:

```json
"resources": [
  { "type": "sandbox_path", "path": "/opt/deliverables", "is_output": true }
]
```